# The Order of Work in /explore-data

The `/explore-data` skill in the data plugin of Anthropic's knowledge-work-plugins repository sets out a numbered workflow for profiling a dataset. Its first six steps run in this order.

**Step 1, Access the Data.** With a data warehouse MCP server connected, Claude is told to settle which table is meant, dealing with schema prefixes and suggesting matches for an ambiguous name. Metadata queries follow, retrieving column names, types and any available descriptions, and profiling queries are then run on the live data. With a CSV, Excel, Parquet or JSON file, Claude is told to load it into a working dataset and infer column types from the contents.

**Step 2, Understand Structure.** The table's overall makeup is examined and its columns are classified.

**Step 3, Generate Data Profile.** Table-level metrics are gathered: how many rows there are in total, how many columns and of which types, approximate table size when metadata offers it, and the date range covered, from the min and max of date columns. The results are shown as a clean summary table in which dimensions, metrics, dates and IDs form the groups.

**Step 4, Identify Data Quality Issues.** Potential problems are flagged.

**Step 5, Discover Relationships and Patterns.** This step comes after individual columns are profiled. It looks for ID columns that might be foreign keys into other tables, drill-down hierarchies such as country > state > city, numeric columns that are correlated, columns apparently derived from others, and columns that are redundant because their information is identical or nearly so.

**Step 6, Suggest Interesting Dimensions and Metrics.** Recommendations are drawn from the column profile.